**Claude Code cloud sessions and remote control in custom roles**

Claude Code cloud sessions and Claude Code remote control are two capabilities that a custom role can grant on a Claude Enterprise plan. A custom role is a set of permissions that governs members whose role is set to "Custom." Any custom role that already granted Claude Code has both capabilities turned on, so its users' access doesn't change. To restrict either one, open the role and turn it off under Claude Code on the Capabilities tab.